**Decision Guide: Bid or No-Bid with the grant-rfp-writer Skill**

The grant-rfp-writer skill in Anthropic's small-business plugin places the go/no-go decision, the choice of whether to bid, ahead of any drafting. Its gotchas file calls the reverse order the skill's most expensive failure, since evenings go into a response the organization was never eligible for and the proposal is rejected unscored. Three questions from that file feed the decision.

**Does the solicitation contain a hard disqualifier?** Claude is told to look for mandatory requirements the organization cannot meet, such as a past performance threshold in Section L of the solicitation. The skill's made-up example, for an HVAC solicitation, shows the answer it wants:

```
NO-BID — mandatory past performance requires 3 federal contracts over USD 500k
in 5 years. You have 1 (USD 310k, 2024). Hard disqualifier in Section L.
Recompetes in 2029; two more qualifying contracts makes it a real target.
```

The response names the requirement, the shortfall and what would change the answer when the contract is competed again. The file puts the cost of this check at ninety seconds.

**Will portal registration finish in time?** SAM.gov and several agency systems take days to weeks to register with, so portal status is checked before the go decision. When registration will not complete in time, the verdict is no-bid, with a note to register now for the next cycle.

**Can the organization deliver if it wins?** Poor delivery damages the past performance record, the asset that wins later awards, and for a small organization a single bad record closes many doors for years. Capacity is check 4 of the go/no-go, ahead of fit and odds.